**How do I confirm that a corrected tunnel domain or ID really took effect?**

Test the tunnel with a tool call. For a Claude Enterprise MCP tunnel, that test comes after the deployment steps, and you follow only the set of steps that matches the install's server certificate:

- **Your own server certificate:** setup doesn't run. You check the certificate against the correct domain, renew it if a check fails, correct any added Docker Compose host and apply the change.
- **A certificate that setup issues:** you remove the stored domain, run setup, and finish the Helm or Docker Compose steps.

For a research preview tunnel, such as one showing a **Beta** badge, this procedure applies only on release 3.0.0 or later.